# Questions from an AWS administrator new to Claude Platform on AWS

**Which system decides whether a request is allowed?**
AWS IAM does. Each API route of Claude Platform on AWS corresponds to an IAM action, and all of these actions share the service prefix `aws-external-anthropic`. Managed policies are also available for common access patterns.

**What does a fully qualified action look like?**
It is the prefix, a colon and an action name in the AWS `VerbNoun` style, as in `aws-external-anthropic:CreateInference`.

**Which actions let an application call Claude and look up models?**

| Task | Route | Action |
| --- | --- | --- |
| Send a message | `POST /v1/messages` | `CreateInference` |
| Count tokens | `POST /v1/messages/count_tokens` | `CountTokens` |
| Read one model | `GET /v1/models/{id}` | `GetModel` |
| List models | `GET /v1/models` | `ListModels` |

**What resource type does the service define?**
The resource type is `workspace`, and its ARN takes this form:

```text
arn:aws:aws-external-anthropic:{region}:{account-id}:workspace/{workspace-id}
```

**Can the region field be empty?**
No. It is always filled in, and it holds the region to which the workspace is bound.

**Where does `{workspace-id}` come from?**
It is the tagged workspace ID that begins with `wrkspc_`. Applications send this same value in the `anthropic-workspace-id` header.

**Is allowing `Get*` and `List*` a sound way to define a read-only role?**
Yes. The verbs were chosen with enough discipline that those two wildcards form a clean read-only boundary. Reading does extend to content, however. `GetFile` permits downloading file bytes, `GetSkill` permits downloading skill content, and `GetBatchInference` permits downloading batch results.